`sts:TagGetWebIdentityToken` and its companion `sts:GetWebIdentityToken` let the Claude Platform on AWS gateway call AWS STS as the requesting principal and obtain a JWT for Anthropic. Administrator access includes both, as do the managed policies `AnthropicFullAccess`, `AnthropicLimitedAccess`, and `AnthropicReadOnlyAccess`. A custom policy needs statements like these, or requests return a 403 `permission_error` even with `aws-external-anthropic` actions allowed:

```json
[
  {
    "Effect": "Allow",
    "Action": "sts:TagGetWebIdentityToken",
    "Resource": "*"
  },
  {
    "Effect": "Allow",
    "Action": "sts:GetWebIdentityToken",
    "Resource": "*",
    "Condition": {
      "ForAnyValue:StringEquals": {
        "sts:IdentityTokenAudience": [
          "https://api.anthropic.com",
          "https://platform.claude.com"
        ]
      },
      "StringEquals": {
        "aws:CalledViaLast": "aws-external-anthropic.amazonaws.com"
      }
    }
  }
]
```

The conditions limit the second action to gateway calls that name one of Anthropic's two audiences.